Trusted organizations, in the Claude Managed Agents beta, are other organizations whose access tokens and API keys are allowed to work in your sandboxes as the session organization's credentials do. Trust does not make their keys permanent fixtures of a `limited` cloud sandbox. The main migration of Claude API calls leaves these keys where they are, and a separate cleanup job should follow: move the calls that still use them out of the sandbox and remove the keys.